**Q: I nested my hooks under `experimental` in `plugin.json` since they're still rough, and I think I typed `mcpservers` in lowercase. Will the Claude plugin directory let that slide?**

No, each of those blocks submission. The keys in `plugin.json` that declare a plugin's components, such as `hooks` and `mcpServers`, must be spelled exactly as the plugins reference spells them, and they must stay out of the `experimental` object.

Move `hooks` out of `experimental` and correct the second key to `mcpServers`, with a capital S. The developer portal's report gives this finding no title and states the rule in words. Because it is marked **Blocking**, you can't submit until you push the fix and select **Re-validate**, since a report covers only the commit that validation read.